Oluwaseun develops internal tools for a manufacturing firm that uses Claude through Microsoft Foundry. She needs to remove a superseded maintenance manual that was uploaded there, and she is not sure where her Foundry key belongs or what the address should look like.

For the Delete File endpoint on Microsoft Foundry, the key goes in a header named `api-key`. The host name begins with the Foundry resource name, and the path carries an `/anthropic` prefix ahead of `/v1/files/`:

```bash
curl https://$ANTHROPIC_FOUNDRY_RESOURCE.services.ai.azure.com/anthropic/v1/files/$FILE_ID \
    -X DELETE \
    -H 'anthropic-version: 2026-10-21' \
    -H "api-key: $ANTHROPIC_FOUNDRY_API_KEY"
```

She fills in three variables: `ANTHROPIC_FOUNDRY_RESOURCE` for the resource name, `ANTHROPIC_FOUNDRY_API_KEY` for the key, and `FILE_ID` for the ID of the manual she wants deleted. The method is `DELETE` and the version header is `2026-10-21`.